Working on a command-line utility written in Rust, Oskar wants it to call the Claude API. When he asked Claude Code for help some time ago, it suggested cURL, which he then had to translate into Rust himself.

Claude Code 2.1.352 added Rust to the `/claude-api` skill, the Claude Code skill that helps with writing code against the Claude API. In Rust projects, Claude now uses the Anthropic SDK for Rust instead of suggesting cURL. Oskar can open his Rust project in Claude Code on that version and invoke the skill:

```
/claude-api
```

The code that results is built on the Anthropic SDK for Rust, which fits his project's language directly. The change is tied to Rust projects, where cURL had been the suggestion before this release.